Comparing the big medical device makers side by side is the job handed to a first-year research associate. The competitive landscape step of the `sector-overview` skill, in Anthropic's anthropics/financial-services repository, gives the format. It profiles the top 5-10 players in this table:

| Company | Revenue | Growth | EBITDA Margin | Market Share | Key Differentiator |
|---|---|---|---|---|---|

EBITDA is earnings before interest, taxes, depreciation and amortization. Each company also gets a brief profile with four parts: a business description of 2-3 sentences; its strategic positioning and moat, or lasting competitive advantage; recent developments such as earnings, M&A and product launches; and a valuation snapshot. The snapshot uses P/E (price to earnings), EV/EBITDA and EV/Revenue, where EV is enterprise value.